**Matching a folder inside a repository**

Suppose a plugin should be suggested to anyone working in a repository's `infra` folder, wherever the repository sits on disk. Claude Code supports this because, inside a git repository, it compares the pattern with the working directory's path relative to the repository root as well as with the absolute path. Outside a git repository, the absolute path is what gets compared. Separators are normalized to forward slashes and case doesn't matter. These rules govern the `cwd` signal, set under `relevance.signals` in the plugin's `marketplace.json` entry.